**`pause_after_compaction`: needed for one pattern, not the other**

`pause_after_compaction` separates the two ways of continuing after threshold compaction, the Claude API's beta automatic summarization (header `compact-2026-01-12`). Set to `True` in the `compact_20260112` edit, it lets the application reinsert recent turns after the `compaction` block so their wording survives exactly. A conversation that continues from the summary alone omits the field and never rebuilds its message list. The Python edit for the verbatim case looks like this:

```python
context_management={
    "edits": [
        {
            "type": "compact_20260112",
            "trigger": {"type": "input_tokens", "value": 100000},
            "pause_after_compaction": True,
        }
    ]
}
```